A Claude profile doesn't outlast the account behind it. The page at claude.ai/u/your-username, part of a beta feature on Ultra plans, survives a plan change, since you keep your username when you switch plans. One action that does remove the profile is deleting your Claude account, which takes the profile along with it.